A long-term AI roadmap is "probably no more than three months these days," in the words of Sherif Mansour, who added that what matters most for organizations is empowering teams with a set of tools to respond to change quickly. Mansour is Head of AI at Atlassian, where, as Anthropic's case study describes, retired models are replaced by newer ones with no re-architecting. Each Atlassian team with a new capability authors its own evaluations, compares models on quality and cost, and ships the best performer.